The web-based admin console is where Claude Desktop on third-party (3P), the Claude Desktop mode that uses an organization-configured inference provider, is administered. Configuration through MDM (mobile device management) or a bootstrap server is also possible. With the Enterprise Admin Console, administrators work from **Organization settings** on claude.ai to add users and groups, connect single sign-on and SCIM, assign administrator roles, and set per-group permission policies. Deployments configured through MDM or a bootstrap server manage access through those channels.